A property manager in São Paulo stopped opening his inbox once Claude Duet began sending him a morning brief and updates. One afternoon a tenant's email about a burst pipe sat unseen for a while. This matches a known limit of Claude Duet, the research preview for Pro, Max, and Ultra plans: it checks accounts at set intervals, so an urgent message can land between two checks.

Timing isn't the only gap. Claude Duet can make mistakes, including misreading a thread or misjudging what is urgent. The manager should keep an eye on his inbox himself when emergencies are possible, and he should read each draft and each approval request before confirming it, so that a misread thread doesn't become a sent reply.